**I assumed that turning memory off for a chat inside a Claude project only blocks my personal memory, and the project's memory still loads. Right? Also, how does this work with voice?**

That assumption is wrong. The single-chat "Memory" option in the "+" menu behaves in projects just as it does elsewhere, and a project chat begun with memory off draws on neither your account memory nor the project's own memory.

For voice mode, the order matters. Switch memory off first, and tap the voice button after that. As with any chat, the setting has to be chosen before the conversation starts, because it can't be altered later without starting a new chat.